The developer for a small garden center has a Python function that reports how many of a plant are in stock. So far she runs it herself and pastes the number into her prompts. She would like Claude to be able to call it.

The Python Agent SDK's `tool()` decorator defines MCP tools with type safety. Applied to an async function, it produces an `SdkMcpTool`. It takes `name`, a unique identifier, and `description`, a human-readable account of what the tool does. `input_schema` is a type or dict defining the input parameters. The optional `annotations` argument takes `ToolAnnotations`, which are behavioral hints to clients.

```python
from typing import Any
from claude_agent_sdk import tool


@tool("check_stock", "Report how many of a plant are in stock", {"plant": str})
async def check_stock(args: dict[str, Any]) -> dict[str, Any]:
    return {"content": [{"type": "text", "text": f"Stock for {args['plant']}: 14"}]}
```

She left out `annotations`, which defaults to None.